# Preparing the network and AWS account for Claude Desktop on Claude Platform on AWS

These steps are for an administrator who is connecting Claude Desktop on 3P (19.9903.0 or later) to a workspace in Claude Platform on AWS, the Claude API that Anthropic operates and bills through an AWS account.

1. **Open the firewall.** Allow the inference provider hosts that are listed for Claude Platform on AWS.

2. **Turn on private DNS if you use AWS PrivateLink.** Enable it for the endpoint, so that Claude Desktop reaches the endpoint at the same address. Skip this step if you don't use PrivateLink.

3. **Make your own proxy transparent.** If requests go through a proxy that you run, configure it to pass each request through unchanged. From Claude Desktop 19.39161.1, Claude tab sessions in **Manual** mode ask the provider to review Claude's shell commands and sub-agents. A proxy that refuses requests asking for that review can cause turns in the Claude tab to fail, and Claude Desktop has no setting that switches the review off.

4. **Enable outbound web identity federation.** This is turned on once for the AWS account.

5. **Test the connection.** Open **Developer > Configure Third-Party Inference…**, set **Inference provider** to **Claude Platform on AWS**, fill in the connection fields, and click **Test connection**.

If the test answers with HTTP 403, or reports that outbound web identity federation is disabled, return to step 4 and confirm that federation is on for the account. Then confirm that the IAM principal Claude Desktop authenticates as holds the required IAM policy permissions, since both items belong to this check.